Nightly jobs at a solar-panel monitoring firm run under an Anthropic service account. To avoid a gap, the developer set `create_before_destroy` on it so that a successor exists before the old account goes. Terraform marked the account as tainted, and now the step that creates the successor fails.

The cause is the name. In a forced replacement of an `anthropic_service_account` with `create_before_destroy`, Terraform creates the new account first and archives the old one afterwards. Two service accounts that aren't archived can't share a name, so the new account is refused.

With the Anthropic Terraform provider, the fix is to set a different `name` in the same apply that replaces the old account:

```hcl
name = "solar-nightly-2"
```

Service accounts also have `deletion_protection`, `true` by default, which must be turned off in an earlier apply.